**I figured workflow agents were using up our subagent quota on self-hosted Claude Managed Agents, since the agent stopped being able to start subagents. Is that what's happening?**

Workflow agents aren't the cause. The agents of dynamic workflow runs don't count toward `limits.max_live_subagent_threads`, and they have their own caps under `workflows`.

Idle subagent threads are worth checking first. `limits.max_live_subagent_threads` (`CMA_LIMITS__MAX_LIVE_SUBAGENT_THREADS`) is the most subagent threads that one session can hold at once, `25` by default. A thread keeps counting until it's archived or terminated, even when it's doing nothing. At the limit, the agent can't start another subagent.

You have two ways out: get finished threads archived or terminated so that they stop counting, or raise the setting, which accepts values from `1` to `4000`.